**Q: I found a bug in anthropics/claude-for-financial-advisors. If I open an issue or send a pull request, Anthropic will pick it up, right?**

You shouldn't count on it. The README labels the Claude for Financial Advisors repository a reference implementation that is not actively maintained or monitored and is not accepting contributions. It warns that issues and pull requests may not receive a response, and it says the project is provided AS IS, without warranty. For people who fork or adapt the plugin, the README points to CONTRIBUTING.md, which describes how the plugin is put together and which design rules to keep.